After turning off plugin uploads at a logistics company, Dev gets a screenshot from a dispatcher that still shows **Upload plugin** and **Create a plugin** in the menu. He assumes that the setting never arrived. It may well have. In Claude Desktop on third-party (3P), setting the managed configuration key `userPluginUploadsEnabled` to `false` stops users from uploading plugins or creating them with Claude. The organization's plugins and anything that users uploaded earlier stay in place.

The two menu items remain in Claude Desktop 19.39161.0 or later because users also add skills with them. To hide both **Upload plugin** and **Create a plugin**, Dev sets `skillCreationEnabled` to `false` as well. That second key also stops users from creating or uploading skills in the app, although existing skills keep working.